**Q: First time wiring up tools on the Claude API with thinking enabled. My function ran and I have its output. What exactly goes in the follow-up request?**

Send every block from the first turn, then add your function's output as the `tool_result`. In order, the input holds the tools configuration, the user message, Claude's thinking block, its text response, its tool use request and the tool result.

Pay attention to the thinking block, which holds the reasoning Claude produced along with the tool request. Return it whole and unmodified, with its signature, because the API uses cryptographic signatures to verify that thinking blocks are authentic. This holds even on models such as Claude Haiku 4.5 that strip earlier thinking: the block stays with its tool result until the next `user` turn.